# Code review: returning MCP tool results to Claude in Ruby

A teammate submitted this draft for a Ruby client that uses the `mcp` gem to call a Model Context Protocol (MCP) server and the Anthropic Ruby SDK to call Claude. Here `tool_uses` holds the tool requests from Claude's response and `messages` is the conversation history.

```ruby
tool_uses.each do |tool_use|
  result = @mcp_client.call_tool(name: tool_use.name, arguments: tool_use.input)
  messages << { role: "user", content: result.dig("result", "content").to_s }
end
```

**The results are not matched to requests.** Every `tool_use` needs a matching `tool_result`. Build a block with `type: "tool_result"` and set `tool_use_id` to the request's `id`.

**Failures are hidden.** Copy the MCP result's `isError` flag into `is_error`.

**The content is stringified whole.** MCP `content` is a list of block types. Forward the text items only, and reserve `to_s` for content that is not an array.

**The history has the wrong shape.** Append Claude's response as an `assistant` message first, then put all results into one `user` message.

```ruby
tool_results = tool_uses.map do |tool_use|
  result = @mcp_client.call_tool(name: tool_use.name, arguments: tool_use.input)
  is_error = result.dig("result", "isError") == true
  content = result.dig("result", "content")
  result_text = if content.is_a?(Array)
    content.filter_map { |content_item| content_item["text"] }.join("\n")
  else
    content.to_s
  end
  { type: "tool_result", tool_use_id: tool_use.id, content: result_text, is_error: is_error }
end

# Append the assistant message here, before the results.
messages << { role: "user", content: tool_results }
```

**One pass is too few.** After sending the results, call Claude again with the tools attached and repeat the process. Stop when a response has no tool call or after a fixed number of turns; the MCP client tutorial for Ruby uses `MAX_TOOL_TURNS = 10`.